**Q: I've collected my `tool_results` list in Python and have the `clear_at` beta on. One append or two to send results plus the batching reminder to Claude Fable 5.1?**

Two. The user turn contains nothing but the tool results, and the reminder follows as its own turn-scoped system message, which the Claude API clears once a later user message exists:

```python
BATCH_NUDGE = (
    "First privately list what you need next; then request every item "
    "that doesn't depend on another's result in this one response."
)

messages.append({"role": "user", "content": tool_results})
messages.append(
    {"role": "system", "content": BATCH_NUDGE, "clear_at": "next_user_message"}
)
```

Both appends repeat on each round of tool results, and earlier copies of the system entry stay unchanged. The request must enable the beta `mid-conversation-system-clear-at-2026-08-21`.